**The grafana-api skill's request format**

The grafana-api skill is part of the Grafana plugin in Anthropic's claude-tag-plugins GitHub repository, and it includes an endpoint reference for the Grafana HTTP API. According to that reference, all requests go to the address held in `${GRAFANA_URL}` and carry the value of `${GRAFANA_TOKEN}` as a bearer token. A second header, declaring JSON content, is added on any request with a body.

```
Authorization: Bearer ${GRAFANA_TOKEN}
Content-Type: application/json     # on any request with a body
```